Customers who wanted trace data for their Messages API requests and Claude Managed Agents sessions delivered to tools they run themselves got a way to do that on October 14, 2026. On that date Anthropic announced a beta that sends spans (the individual records within a trace) for both kinds of activity to a customer's own tools. The feature is called OpenTelemetry export.